`globs`, `trigger_file_path`, and `parent_file_path` are input fields of the Claude Code `InstructionsLoaded` hook that depend on how an instruction file was loaded. `globs` holds the path glob patterns from the file's `paths:` frontmatter and is present only when `load_reason` is `path_glob_match`. `trigger_file_path` accompanies lazy loads and points to the file whose access caused the load. `parent_file_path` accompanies `include` loads and points to the parent instruction file that included this one.